**Third-party document subpoena (civil)**

A third-party document subpoena, as described in the `subpoena-triage` skill of Anthropic's litigation-legal plugin (claude-for-legal repository), is a civil subpoena that asks for documents from a company that is not a party to the litigation. The skill lists four usual categories of objection to it: relevance, burden, privilege, and place of compliance or geographic reach. As with every type it classifies, the specifics are to be confirmed against the rule researched for the forum.